# Timeline: the life of `differentiation.json`

In the `k12-lesson-differentiation` skill from Anthropic's anthropics/k12-teacher-skills repository, one JSON file precedes and governs the teacher plan and the three tier documents. The skill sets the following order of events.

**Step 5a, before any document exists.** Claude writes `differentiation.json`. This happens on every output path, because the file is the common baseline for all four documents.

**First within the file: the `shared` block.** This is the registry of content entered once, and the skill says to write it first. It carries four required identity fields and an optional duration:

```
shared:
  subject, grade, standard_code, standard_text        (required identity)
  duration?
```

The standard is given verbatim. The tier tasks each receive their own key, `t1`, `t2` and so on, and the exit ticket is stored as `exit_ticket`. Vocabulary, sentence supports and misconceptions are added as composed blocks.

**The rest of the file.** Two other top-level parts complete it. `theme` holds a `primary` color, and `documents[]` holds four entries, each written as free-form `sections` made of a `heading` and `blocks`. The skill's `references/example_differentiation.json` shows the whole structure filled in.

**Making the documents.** All four are produced from the file. The skill forbids Claude from re-typing lesson content into a document from memory.

**Later revisions.** When content has to change after the documents exist, the change goes into `differentiation.json` first.